A team's stated coding standards, the learned idiosyncrasies of its codebase, and context taken from documentation, claude.md files and cursor rules together form the memory bank that informs each of Greptile's AI code reviews. Retrieving from that bank is the job of one dedicated sub-agent, an agent assigned a specific part of the work. Anthropic's case study gives this as an example of how heavily Greptile relies on the sub-agent capabilities of the Claude Agent SDK.